**Our agents still run on `claude-sonnet-4-6`. I figure workload authorization grants need one of the newest models, right?**

No upgrade is needed, because `claude-sonnet-4-6` is supported. Workload authorization grants, the request-only Claude Managed Agents beta that lets an agent call an OAuth-protected MCP server as itself, support these models on the Claude API:

- Fable: `claude-fable-5-2`, `claude-fable-5-1`, `claude-fable-5`
- Mythos: `claude-mythos-5-2`, `claude-mythos-5-1`, `claude-mythos-5`, `claude-mythos-preview`
- Opus: `claude-opus-5-6`, `claude-opus-5-5`, `claude-opus-5`, `claude-opus-4-8`, `claude-opus-4-7`, `claude-opus-4-6`, `claude-opus-4-5-20251101`
- Sonnet: `claude-sonnet-5-6`, `claude-sonnet-5-5`, `claude-sonnet-5`, `claude-sonnet-4-6`
- Haiku: `claude-haiku-5-5`, `claude-haiku-4-5-20251001`

Besides a supported model, your organization needs approved access and the `managed-agents-2026-04-01` beta header.